NightVision is a white-box-assisted DAST and API Discovery platform, according to its listing in the Claude plugin marketplace. DAST stands for Dynamic Application Security Testing. The platform finds exploitable vulnerabilities in two kinds of target: web applications and REST APIs. A NightVision plugin is available that brings the platform's scanning capabilities into a developer's workflow.